**Q: Opening apps inside Claude is a paid-plan feature, right? I don't see it on my account.**

No, it isn't tied to a particular plan. As announced on November 10, 2026, the expanded interactive connector features, which let a connected tool open beside a Claude conversation, were rolling out on all plans, on the web and in the Claude desktop app. They are part of the new Claude experience that brings chat and Cowork together. Anthropic said users would see the features once their account is updated with the new Claude or once their organization turns it on, so check whether either has happened for your account.